# Pause or delete? Stopping a local scheduled task in Claude Code Desktop

Claude Code Desktop gives you two ways to stop a local scheduled task, meaning a task that starts Claude sessions on your machine on a schedule. Both are on the task's detail page, which opens when you click the task under **Scheduled** in the **Code** tab sidebar (**Routines** in apps with the earlier name).

**Pause when you expect to need the task again.** Set **Status** to Paused and scheduled runs stop. Setting it back to Active resumes them. Pausing also works in conversation: in a local Desktop session, tell Claude "pause my dependency-audit task." If you aren't sure which tasks exist, "show me my scheduled tasks" lists them, and the same kind of request can create or edit a task.

**Delete when the task is finished for good.** **Delete** removes the task itself, while two things outlive it.

| Item | After **Delete** |
| :- | :- |
| The task | Removed |
| Sessions the task created | Archived, not deleted |
| Folder holding the task's `SKILL.md` prompt file | Left on disk |

The leftover folder is `~/.claude/scheduled-tasks/<task-name>/`. If you set the `CLAUDE_CONFIG_DIR` variable, look for `scheduled-tasks/<task-name>/` under that directory instead. Desktop doesn't clear the folder for you, so removing it is a manual step.

A nightly audit that you want silent during a two-week holiday calls for Paused. An audit for a project that has ended calls for **Delete**, followed by removing the folder yourself if you don't want it.